Running the riskiest tests within the first 6 months is one sign that a research project is well planned. Others are having more than one path to success, knowing clearly what to do should key assumptions fail, spreading risk across the timeline, and testing assumptions instead of confirming hopes. Anthropic's bio-research plugin groups these five as "good shape indicators" in Risk Assessment and Assumption Analysis, Skill 2 of its scientific-problem-selection skill.